Two minutes before a video meeting, Marcus, an enterprise rep, is scrolling through a five-page summary he wrote last week, hunting for who will attend and what to cover. He needs something short enough to read on the way in. The `/call-prep` skill, shipped in the Sales plugin for Claude Cowork, prepares for a sales call with account context, attendee research and a suggested agenda. It is already structured to read the opportunity, the call transcripts and the plan, and to write a sheet that can be scanned a minute before the call. Marcus adds the Sales plugin and runs `/call-prep` in Claude Cowork. Where an admin manages plugins and Sales isn't available yet, a plain prompt asking for the prep sheet works without the skill.